**Only `created_at` filters? I need sessions that got new messages**

*I thought the Compliance API remote session list couldn't sort by activity.*

It can. List every session once in the default order, then poll:

```bash
curl --fail-with-body -sS -G \
  "https://api.anthropic.com/v1/compliance/apps/sessions/remote" \
  -H "x-api-key: $ANTHROPIC_COMPLIANCE_ACCESS_KEY" \
  -H "anthropic-version: 2026-10-21" \
  --data-urlencode "order_by=updated_at" \
  --data-urlencode "updated_at.gte=2026-12-03T08:00:00Z" \
  --data-urlencode "limit=500"
```

`updated_at.gt` works too. Here `updated_at` is the time of a session's latest transcript activity, and results arrive least recently active first. Sessions last active shortly before your timestamp can also appear. Entries have the same fields as in the default order. The endpoint serves Claude Enterprise organizations. Keep an occasional default-order listing, since polling can miss activity in rare cases.